The founder of a two-person startup has a version of his app ready for customers. He wants to compile it somewhere other than his laptop, see what went wrong if it fails, and then send it to both Apple's and Google's stores. He asks whether an agent can handle those steps and what he must set up first.

The builds and submissions feature of the Expo connector, found on the Claude marketplace, can start, cancel and inspect cloud builds and read build logs. It can also submit apps to the App Store and Google Play.

One condition applies: this requires an Apple or Google developer account connected on expo.dev. Before asking for a store submission through the Expo connector, the founder should make sure his developer account is connected there.